**Where to take a conduct or security concern about @claude plugins**

A conduct matter and a security issue go to different places in Anthropic's repository of SaaS plugins for @claude. The address opensource@anthropic.com is the enforcement contact for the Contributor Covenant Code of Conduct, which the project has adopted. Anyone who wants to report a security issue is directed to the SECURITY.md file instead. Both pointers appear in the CONTRIBUTING.md of anthropics/claude-tag-plugins.